Every Monday an executive assistant finds himself explaining the same background again: what is on the to-do list, how the week is laid out, who matters to which project. He would like Claude to help with this routine without the repeated briefing.

The productivity plugin in Anthropic's anthropics/knowledge-work-plugins repository is meant for this. It manages tasks, calendars, daily workflows and personal context so that users spend less time repeating themselves.

Its connectors, which wire Claude to external tools through MCP servers, cover Slack, Notion, Asana, Linear, Jira, Monday, ClickUp and Microsoft 365. His office tracks work in Asana and runs on Microsoft 365, and both are on that list. The plugin is built for Claude Cowork, where he installs it from claude.com/plugins, and it is also compatible with Claude Code. Once installed, it activates automatically.